**Q: Am I right that grant-rfp-writer would have us skip a bid just because our SAM.gov registration won't finish in time?**

That is correct. The grant-rfp-writer skill in Anthropic's small-business plugin warns that registering with SAM.gov and several agency portals takes days to weeks. For that reason portal status is checked during the go/no-go, the decision on whether to bid, before the go decision is made. If registration will not complete in time, the result is a no-bid with a note to register now for the next cycle. The skill calls a finished, winning proposal that cannot be uploaded the most avoidable loss in this work, and its bad example is drafting for three weeks and starting registration two days out.